`claude-opus-5-6` and `claude-sonnet-5-6` were added as models to the Anthropic Go SDK in version 2.26.0, released on 2026-12-21. Alongside them came the `schema_enforcement_failed` stop reason and thinking titles (beta). One day later, on 2026-12-22, version 2.27.0 extended the beta `stop_details` types to include `schema_enforcement_failed` as well.